**Questions and answers on Alex Albert's Code w/ Claude 2026 session**

*Which session did Alex Albert give at Code w/ Claude 2026 San Francisco?*
Alex Albert, from Anthropic, presented the session titled "The capability curve."

*What is Code w/ Claude 2026 San Francisco?*
It was Anthropic's developer conference. Its program included keynotes and demos, along with conversations with the teams behind Claude.

*When and where did "The capability curve" take place?*
The date was May 6, 2026, and the city was San Francisco, USA. The slot began at 05:35PM and ended at 06:05PM, a span of thirty minutes.

*What claim did the session start from?*
According to the description that Anthropic published, the starting point was that frontier models are gaining capability quickly.

*What did the session cover, and for whom?*
The description summarizes the scope as "Where the curve is going, and what it means for developers building on Claude." One part therefore concerned the future path of frontier model capability, and the other concerned the meaning of that path for people who develop on Claude.

*Can someone who missed the conference still see the session?*
Yes. Anthropic recorded Code w/ Claude 2026 San Francisco for replay, and "The capability curve" is one of the recorded sessions. Its page, at https://claude.com/code-with-claude/session/sf-the-capability-curve, carries a "Watch recording" option.